**Q: Primary Owner, Claude Enterprise. Exact clicks to turn on HIPAA?**

1. Sign in to Claude as the Primary Owner and open Organization settings > Data and privacy.
2. Find HIPAA Compliance.
3. Click "Enable" to start the consent flow. If it's grayed out, hover over it for next steps.
4. Download and review the Business Associate Agreement (BAA), then click "Next."
5. Download and review the Implementation Guide, then click "Next."
6. Click "Accept and enable HIPAA."

The last click counts as accepting the BAA, and you can't undo the change from organization settings afterward. A checkmark in the HIPAA Compliance section shows that it worked.